The Content Mapping Reference is a file named `slide-templates.md` in Anthropic's GitHub repository anthropics/financial-services. It sits at `plugins/agent-plugins/pitch-agent/skills/pitch-deck/reference/slide-templates.md`, which makes it a reference file of the pitch-deck skill inside the Pitch Agent plugin. Its subject is how to map source data onto the sections of a pitch deck template. The process it describes is template-agnostic, so its principles apply regardless of the specific template design.